**The `user` object of a chat**

`user` is a chat-level object (or null) in the Compliance API's Get chat messages response. It identifies the user who created the chat through two fields, `id` and `email_address`:

```json
"user": {
  "id": "user_xyz456",
  "email_address": "user@example.com"
}
```

The object is null when two conditions hold together: the API key is restricted to one organization, and the chat's creator is no longer a member of that organization.